**Deleting a Claude project from the project's own page**

A classic project's own page in Claude includes a way to delete that project:

1. Navigate to the project.
2. Click the three dots ("..." button) next to the pin.
3. Select "Delete."
4. Confirm in the pop-up by clicking "Yes, delete."

The pin is the icon in the upper right corner that pins a project for quick access. Deleting is permanent: the project, its chats, its files, and its instructions can't be restored. If the project is archived, unarchive it first.